To keep MCP servers and the production environment from being blocked later in an agent build, a team should name its source systems and APIs, confirm credentials and network paths, and have a test environment that mirrors production. It should also gather current standard operating procedures, documented decision logic, and the edge cases that experienced staff resolve by instinct. Anthropic's forward deployed engineering playbook lists these in its readiness checkpoint, under "systems and environments" and "process knowledge" respectively, and each must be in place or have a firm date.